**What tools does Community Funding NZ expose?**

Community Funding NZ, All Too Human's plugin for searching New Zealand community grant funders, provides eight tools that an AI can call:

- `flag_funder_detail`
- `get_funder`
- `list_filters`
- `report_outcome`
- `rounds_closing_soon`
- `rounds_opening_soon`
- `search_funders`
- `suggest_funder`

Users are not required to call these by name. They can ask in plain English and let the AI call the tools it needs, or use one of the plugin's three built-in prompts for finding funders, preparing an application and drafting it.